Typing config by hand, a developer at a bicycle-sharing company wrote `"reply_mode": "mention_only"` for the fleet team's Slack channel. The response was a `400` with no `error_code` to search for.

The Claude Tag API (beta, Claude Enterprise organizations only, header `experimental-claude-tag-2026-10-21`) expects the reply mode, which controls how Claude takes part in a channel, as an object:

```json
{"settings": {"reply_mode": {"type": "mention_only"}}}
```

Three malformed shapes return `400`, whether the target is a channel or a workspace: a plain string, an object with no `type`, and an object whose `type` is unknown. The known types are `automatic`, `mention_only`, `always_awake` and `thread`.

The missing `error_code` is normal for a refused reply mode. One appears only when the refused request also set the channel up, and then it is `slack_channel_set_up_settings_refused`.